Kwame, who organizes regional events for a training company, searches HubSpot for people in two cities. He knows dozens of them exist, yet the search comes back empty and shows no error.

His filter used the `IN` operator on the `city` property with capitalized names. The hubspot-api reference in Anthropic's claude-tag-plugins repository warns that in HubSpot CRM search (`POST /crm/v3/objects/{type}/search`), the values given to `IN` or `NOT_IN` for string properties must be lowercase, or they silently match nothing. Both operators take a list in `values: [...]`. Because the failure is silent, the empty result gave Kwame no hint about the cause.

```
"values": ["Lisbon", "Porto"]   # silently matches nothing
"values": ["lisbon", "porto"]   # lowercase, as required
```

He fixes it by lowercasing each string before sending the request.